# Questions and answers on Claude Code trace export and context (beta)

**Do traces need separate connection settings?**
No. Endpoint, protocol, headers and mTLS come from the common OTLP configuration unless you add a traces-specific variable.

**Which traces-specific variables replace the shared value, and which add to it?**
`OTEL_EXPORTER_OTLP_TRACES_ENDPOINT` overrides `OTEL_EXPORTER_OTLP_ENDPOINT`, and `OTEL_EXPORTER_OTLP_TRACES_PROTOCOL` overrides `OTEL_EXPORTER_OTLP_PROTOCOL`. `OTEL_EXPORTER_OTLP_TRACES_HEADERS`, with a value such as `Authorization=Bearer token`, merges with `OTEL_EXPORTER_OTLP_HEADERS`.

**Why might my per-signal endpoint or credential have no effect?**
Where managed settings are present, Claude Code may remove developer-set ones when it starts.

**Can other systems add spans to the trace?**
Yes. While tracing is active, Claude Code can forward W3C trace context to model requests, to MCP requests over `http` or `sse`, and to local commands.

**Does every model provider receive the `traceparent` header automatically?**
No. Conversation and subagent requests sent straight to the Anthropic API get it, as do requests to Claude Platform on AWS when `ANTHROPIC_AWS_BASE_URL` is unset. Amazon Bedrock, Google Cloud's Agent Platform, Microsoft Foundry, and Claude Platform on AWS with `ANTHROPIC_AWS_BASE_URL` set all need `CLAUDE_CODE_PROPAGATE_TRACEPARENT=1`. The header carries the `claude_code.llm_request` span's context.

**Can I correlate events with my application's trace without exporting spans?**
In Agent SDK and `claude -p` sessions with `TRACEPARENT` set, you can. Each OTLP event log record then carries `trace_id` and `span_id` for your application's trace, whether or not a traces exporter is configured.